Setting `include_inherited=true` on the Claude API's beta List Workspace Rate Limits endpoint widens the response. It then contains every rate-limit group with organization-level limits that the workspace can see, even groups for which the workspace stores no override. Each group lists the values inherited from the organization next to the workspace's own overrides, and each value's `source` field tells the two apart.

```bash
curl "https://api.anthropic.com/v1/organizations/workspaces/$WORKSPACE_ID/rate_limits?include_inherited=true" \
    -H 'anthropic-version: 2026-10-21' \
    -H "Authorization: Bearer $ANTHROPIC_API_KEY"
```